Ingrid, a platform engineer, opens her team's new dice server address in a browser and gets a 405 error. The team just added an interactive display, so she wonders whether the routing broke or now needs session tracking.

Neither is the case. The display is an MCP App, UI rendered inside a Claude conversation, and the JavaScript MCP Apps quickstart server uses stateless Streamable HTTP as its transport. Every MCP message arrives as a POST to `/mcp`, while GET and DELETE on `/mcp` return 405. Each request builds a fresh server, and `sessionIdGenerator: undefined` means no sessions:

```js
app.post('/mcp', async (req, res) => {
  const server = buildServer();
  const transport = new StreamableHTTPServerTransport({ sessionIdGenerator: undefined });
  res.on('close', () => { transport.close(); server.close(); });
  await server.connect(transport);
  await transport.handleRequest(req, res, req.body);
});
```

Adding the MCP App leaves everything below `buildServer()`, the function that registers the tool and resource, unchanged from the first MCP server quickstart.